**Build log: first attempt at an EFS bucket from a deployment pipeline**

These notes record a Terraform run that creates an Amazon S3 bucket for Enterprise Frontier Safeguards (EFS) on Claude Platform.

*Entry 1.* I placed the Claude Console's file, unmodified, in a new directory of its own, because each bucket needs a separate directory. I skipped the directory from our earlier setup, whose outputs show `anthropic-efs-ingest`. Current role names carry a 20-character digest made from `organization_id`, `user_profile_id` and `bucket_name`. Applying over roles that lack the digest would delete them and cut off Anthropic's access, so those roles stay as they are and we contact Anthropic.

*Entry 2.* I renamed the pipeline role before using it. The draft name was `anthropic-efs-deployer`. The bucket policy refuses roles whose names start with `anthropic-efs-`, apart from pathless roles in this account that continue with the bucket's digest and a hyphen. Our own roles keep that text out of both name and path.

*Entry 3.* Tooling meets the requirement of Terraform 1.5 or later and an AWS provider in `>= 5.0, <= 6.75.0`, with credentials for the account that will own the bucket.

*Entry 4.* The apply stopped without changes because the AWS profile set a region different from the `region` variable. A region in GovCloud (US), China or another separate part of AWS would also have stopped it. The rerun used the region from the Console's command:

```bash
terraform init
AWS_REGION=us-east-1 terraform apply -var "bucket_name=<bucket name>" \
  -var "organization_id=<organization id>" -var "region=us-east-1"
```

*Entry 5.* I read the plan, applied it and pressed "Test setup" in the Console. That test fails for a bucket in any region other than the one entered there. Without a Console command, the choice is us-east-1, which Anthropic recommends.